The Rivet SDK runbook in the Zoom plugin, a partner-built Claude plugin in `anthropics/knowledge-work-plugins`, carries a warning about naming. It states that "SDK/API names can drift by version," so an identifier that was right for one release of `@zoom/rivet` may differ in another. The runbook's advice is to validate names against two references, the changelog and TypeDoc, and to do so before release.